When server-side checks fail to reach a Claude Code session running in auto mode, Claude Code checks actions such as shell commands by making its own classifier requests. Unless the API no longer accepts them, these requests keep auto mode working and add to token usage the way they did previously. The message that signals this situation is:

```text
We're changing auto mode to no longer charge for classifier requests in Claude Code. However, this session isn't eligible.
```